You can leave a working Agent Skills integration alone and migrate on your own schedule. The Claude Skills API, which manages those Skills (packaged instructions, scripts and resources), went out of beta without breaking existing callers: they keep functioning and keep seeing the response shapes they were built against. The switch to the current shapes happens only when a request stops sending one beta header value, and new code needs no beta header at all. That value is `skills-2025-10-02`, sent in `anthropic-beta`.